**Could someone paste a skeleton for `SKILL.md`? I can't remember what goes above the `---` and what goes in the body.**

Every Agent Skill for Claude needs a `SKILL.md` file, and it opens with YAML frontmatter enclosed between two `---` lines. The Markdown body follows the second one:

```markdown
---
name: your-skill-name
description: Brief description of what this Skill does and when to use it
---

# Your Skill Name

## Instructions
[Clear, step-by-step guidance for Claude to follow]

## Examples
[Concrete examples of using this Skill]
```

Nothing goes above the first `---` in this template. Between the two markers, `name` and `description` are the required fields. Below them come a title heading, an `## Instructions` part with step-by-step guidance for Claude, and an `## Examples` part with concrete uses of the Skill.